Saving Claude's reply to a conversation history means saving all of it. A Claude API reply arrives in pieces called blocks, and the app should store every block exactly as Claude sent it, including blocks that look empty. Thinking blocks, which contain Claude's thinking before the answer, are the reason: when the app sends them back with the next message, Claude can build on that thinking. With Claude Opus 5.6, thinking blocks look empty by default yet hold the full thinking in encrypted form.